A systems administrator at a dental group is drafting a staff notice. Her Claude Enterprise organization already has the HIPAA configuration for Claude Code and Cowork (local mode), leadership wants to add cloud work, and colleagues keep asking what will stop working.

That move is to the unified HIPAA configuration, an organization setting on Enterprise plans. From her starting point, only four settings turn off, and only if they are on today:

- Network egress, unless an Owner accepted its terms. The domain list is kept.
- The built-in GitHub integration, even if an Owner accepted its terms.
- "Always allow" for connector tools that make changes.
- Connectors whose terms no Owner has accepted. Their tool permissions change to Blocked.

If none of the four is on, nothing in use turns off. Beforehand, she should record which are on, plus each connector's tool permissions, because earlier settings aren't restored automatically.